Database size and autoscaling each affect how you upgrade the server of self-hosted Claude Managed Agents on Kubernetes. With autoscaling on, stopped servers remain stopped after an ordinary `helm upgrade`, and the two steps for autoscaled servers are what start them. With more than a few gigabytes of data, Helm needs to keep waiting while the new release migrates the database, which is the job of `--timeout 30m`. From the top directory of the new archive, that version of the command reads:

```bash
helm upgrade cma-server kubernetes/server/chart --namespace cma-server -f cma-server-values.yaml --wait --timeout 30m
```